Eight people asked about bulk orders at a print shop this month, and the owner wonders whether an assistant that sorts prospects would hide the weaker ones from him. He would like to see every name.

With the lead-triage skill in Anthropic's Small Business plugin, a list that size appears in full. The skill applies what it calls the "≤10 rule": when there are 10 or fewer leads, the ranked output shows all of them. The skill's happy-path example demonstrates this with a sample list and states it at the top: "7 leads → show all (≤10 rule)." All seven are ranked there, including leads 4–7, which score only 30–45. Because eight is within the limit of 10, the print shop owner's whole list would be ranked and shown.